**Q: How many auth and meeting methods do I have to implement for the Zoom Windows Meeting SDK, and does the count hold across releases?**

For SDK v6.7.2, the `zoom-meeting-sdk-windows` skill states that 6 auth methods plus 9 meeting methods are required. The skill, part of the partner-built Zoom plugin in Anthropic's knowledge-work-plugins repository, warns that different versions have different requirements, so those counts apply to v6.7.2 specifically. On another version of the Zoom Meeting SDK for Windows, it recommends verifying the required methods against the headers with this command:

```bash
grep "= 0" SDK/x64/h/*.h
```

Its Interface Methods Guide (`references/interface-methods.md`) covers the required virtual methods.